Kenji, a site reliability engineer at a travel startup, switched on a workload identity federation rule for the staging workspace and got a 200 back. Yet his deployment job's token exchange into staging is rejected, while the same rule works in the default workspace.

The explanation lies in what the Claude API's Add Federation Rule Workspace endpoint (`POST /v1/organizations/federation_rules/{federation_rule_id}/workspaces`, beta organization API) verifies. A rule has a target service account, and the endpoint does not test at enablement whether that account is a member of the workspace. Membership matters later: token exchange into the workspace is refused unless the target belongs to it. The default workspace works because the target is implicitly a member there. Kenji's fix is to make the rule's target service account a member of staging.